When a report that was meant to be narrowed by project tag comes back holding all of the organization's usage, the tag key in the filter deserves a look. Claude Platform's Usage and Cost Analytics API (a beta, enabled by the `analytics-usage-cost-2026-08-24` header) produces this result under one combination: the key is one that the organization never created, and the filter's entry for it is blank. That combination is an empty entry on an uncreated tag key, and it matches every piece of usage.